**A bundle I never added shows up on a channel's page in Claude Tag. Can I add a rule on that channel to swap it?**

A channel doesn't take rules of its own. The bundle may come from a channel rule, which attaches bundles to Slack channels by name pattern. The channel's page lists rule-attached bundles as rows in its **Claude's access** table, next to bundles added to the channel directly.

To change which bundles a rule attaches, an Owner edits the rule itself; its row on the **Channels** tab opens its page. Check both scopes, because rules for all workspaces and rules on the channel's workspace apply together. A channel matching one of each gets the bundles from both.